**Comparing Opus, Sonnet and Haiku from one OpenAI client**

*I'd like to run one prompt across several Claude models without leaving the OpenAI Python SDK. Do I have to check an allowlist first?*

There's no need. OpenAI SDK compatibility, Anthropic's layer for calling Claude with an official OpenAI SDK, is available on every Claude model through the Messages API on the Claude API. Change only the model name:

```python
# client: an OpenAI client with base_url="https://api.anthropic.com/v1/"
for name in ["claude-opus-5-6", "claude-sonnet-4-6", "claude-haiku-4-5-20251001"]:
    response = client.chat.completions.create(
        model=name,
        messages=[{"role": "user", "content": "Who are you?"}],
    )
    print(name, response.choices[0].message.content)
```

Some parameters still vary by model. Claude 4.7 and later models and Claude Mythos Preview return a 400 error for any `temperature` below 1, so omit it for them. Testing and comparing models is the layer's main purpose; the full feature set requires the native Claude API.